# Grounding an answer in proprietary research: the case of IDC Quanta

IDC Quanta, from IDC Research (IDC), is an AI-powered technology intelligence platform through which customers reach IDC's proprietary forecasts, market data and research. Used in Claude, it lets a customer size a market, benchmark performance, choose a vendor or shape a strategy.

Anthropic's article of October 28, 2026 describes two properties that tie Claude's answers to IDC's work. The first is consistency: Quanta hands Claude the same data and definitions that an IDC analyst works from, so a growth rate or market share matches the figure IDC would publish. The second is traceability: every answer cites the IDC document or dataset behind it.

The competitive brief, one of the article's illustrative uses, shows citation in practice. A corporate strategy lead asks Claude for a brief on a competitor. Claude returns that company's positioning, market share, product capabilities and recent acquisitions, cited to IDC's research. By the article's account, a job that once took a day's worth of research is finished in minutes.

Lorenzo Larini, CEO of IDC, described a related task. Assessing the impact of a competitor's acquisition, he said, used to cost a market intelligence professional hours of pulling reports, synthesizing findings and producing a brief. "Now, they can open Claude, ask what that acquisition means for their business, and get a board-ready analysis in minutes, grounded in IDC's research and more than 15 billion data points," he said. Larini also gave the reason for the integration: IDC brought Quanta into Claude "because that's where many of our customers already work."